**Data retention requirement, rate limits and model access**

A data retention requirement is one of three things to confirm before you update a Claude Managed Agents (beta) agent to a new model. The workspace must also be able to use that model and must have high enough rate limits for it. Missing retention can go unnoticed at first, because the update itself can succeed. The failure shows up later, when sessions call the model and report a `session.error` event.